**So if data isn't under our key, is the feature gone, optional, or just running as usual?**

It stays available, and in some cases it's optional. With customer-managed encryption keys (CMEK) on Claude Platform, features that store data under Anthropic's key remain usable, but that data isn't encrypted with your key. You can turn off some of them in **Settings**, though not all: Claude Console Feedback, for example, has no off switch. Preserved records also belong in this category. Anthropic can preserve specific records in three narrow cases, and those records are encrypted with Anthropic's key instead of yours.